**Starting a crossword generator the short way**

A puzzle maker wants Claude to return clues as records holding a number, a direction and the clue text. His first draft calls Claude, loads the text as JSON and then checks each key with a chain of `if` statements.

JSON outputs, the structured-outputs feature of the Claude API that holds a reply to a schema, can be requested in two ways. The recommended one is the SDK method `client.messages.parse()`, because it validates the response against the schema automatically, which replaces the chain of checks. The other is `messages.create()` with the schema given under this parameter:

```
output_config: {format: {...}}
```

In Python and TypeScript, `messages.parse()` raises an error on JSON that was cut short, and `parsed_output` is null when `content` is empty, so the generator should handle both cases.